`actions/github-script` is a GitHub Action that can fetch the workflow's OIDC identity token from JavaScript, giving the same capability as a curl call to the runner's token endpoint. For Workload Identity Federation with the Claude API, the script awaits `core.getIDToken` with the audience and saves the resulting JWT with `fs.writeFileSync`. The job still needs the `id-token: write` permission.

```yaml
- name: Fetch GitHub OIDC token
  uses: actions/github-script@v8
  with:
    script: |
      const fs = require('fs');
      const token = await core.getIDToken('https://api.anthropic.com');
      fs.writeFileSync('/tmp/gha-jwt', token);
```